**Surely tightening a domain entry so it blocks access counts as a removal for Claude Tag's restricted organizations?**

It counts as an add. When an organization has restricted changes (it can't add repositories, plugins, credentials, or domain entries to a Bundle), the Claude Tag API answers an update to a credential or domain entry the way it answers a request that adds one. That holds even if the update narrows or blocks access. An organization that stores its data outside the US, for instance, gets `503` on every try.

Deleting is different: the restrictions don't prevent deleting a credential or domain entry, although an organization that uses a customer-managed encryption key (CMEK) can get a `403`. You might be unable to add a deleted item back. The API is in beta and for Claude Enterprise organizations only.